**Adaptive thinking: converting a Messages API request in Python**

Adaptive thinking replaces the fixed budget of extended thinking with an effort level. Migrating takes three edits: remove `budget_tokens`, set the thinking type to `"adaptive"`, and set depth with `output_config.effort`. In the Python SDK, with `client = anthropic.Anthropic()` and the user's text in `prompt`, the extended thinking call on Claude Sonnet 4.6 is:

```python
response = client.messages.create(
    model="claude-sonnet-4-6",
    max_tokens=16000,
    thinking={"type": "enabled", "budget_tokens": 10000},
    messages=[{"role": "user", "content": prompt}],
)
```

The migrated call is:

```python
response = client.messages.create(
    model="claude-sonnet-4-6",
    max_tokens=16000,
    thinking={"type": "adaptive"},
    output_config={"effort": "high"},
    messages=[{"role": "user", "content": prompt}],
)
```